Video files have filled up Jonah's laptop. Midway through a build that Claude Code is running for his portfolio site, the command stops short, and he needs to know what happened and where to clear space.

Claude Code 2.1.309 improved disk-full handling in two places. A Bash command that is cut off by a full disk now says so and names the folder to free up. Jonah can read the folder name in the message and remove files there.

The second place is startup. Starting Claude Code on a full temp volume now prints a clear message, not a raw ENOSPC error. If Jonah relaunches while his temp volume is still full, he gets a readable explanation in place of the bare error code.